**Q: Claude for Intune is just a setting inside the regular Claude mobile app, right?**

No, it is its own app. Anthropic's changelog entry of October 5, 2026 describes Claude for Intune as a separate Claude app for iPhone and iPad, made for organizations that manage those devices with Microsoft Intune. Employees download it under the listing name "Claude Intune," either from the App Store or from their Company Portal, once their IT team has finished setup. The two devices Anthropic names for it are iPhone and iPad.